# Who Said What: Notion's Team on Claude

Three people from Notion, the collaborative AI workspace, are quoted in Anthropic's case study of the company's work with Claude and Claude Managed Agents (Anthropic's APIs for cloud-hosted agents).

**Simon Last, co-founder leading Notion's AI efforts.** Last described Notion's aim as wanting to "automate busy work out of knowledge work and free up humans so they can do more high-value activities." His team evaluated models from multiple providers and found that Claude Opus consistently led in reasoning, instruction-following and tone. As Notion looked to expand to one-click skills, he said, tasks like writing and editing were better served by Anthropic's models, and the company judged Claude "the best across the board." Last also credited prompt caching with making Notion AI faster and cheaper while maintaining quality, which allows a more responsive user experience. The case study puts its effect at 90% lower costs and up to 85% lower latency.

**Sarah Sachs, AI Lead Engineer.** Sachs spoke about a specific model: "We've found that Opus 4.6 excels at interpreting what users actually want, producing shareable content on the first try." Together with the model's speed, token efficiency and "surprisingly low cost," she said, this made it the first time Notion was making Opus available in Notion Agent.

**Eric Liu, Product Manager.** Liu explained how Notion's own agent and Claude differ. The in-house agent is good at using Notion but not the best at coding, which Claude does very well. Claude is also strong at producing the "long tail of artifacts" that exist beyond Notion pages, he said. Liu recounted kicking off 30 prototype tasks at once and returning later to find all of them finished.